MCP Apps, the interactive widgets shown in place of a plain tool result, can also come from an MCP server that Claude Code connects itself. This works in Claude Desktop on 3P 19.9903.0 or later, in a Code session on the device or in WSL. Claude Desktop shows the widget in a frame that the app serves itself, not on `*.claudemcpcontent.com`. Code sessions on an SSH host don't show these widgets, and neither does a HIPAA-ready organization managed from the Enterprise Admin Console. With `disableNonessentialServices` set to `true`, the conversation shows the plain tool result.